**Replying in a thread on a Linear issue**

A threaded reply on a Linear issue is made by supplying `parentId` along with `issueId` and the Markdown text in `body`. Those three fields make up the input of `commentCreate`, the Linear GraphQL API mutation for posting comments, as documented by the linear-api skill in claude-tag-plugins. Changing the text afterwards calls for `commentUpdate(id, input: {body})`, and removing the comment calls for `commentDelete(id)`.

```graphql
commentCreate(input: { issueId: "...", body: "...", parentId: "..." }) { success }
```